A support dashboard that condenses customer comments needs each summary back quickly. In Python, the steps are to create an Anthropic client, send the feedback as a user message, and print the text block from the reply. Speed comes from pairing the model with the cheapest and fastest effort level, while 1024 tokens leaves room for thinking.

```python
client = anthropic.Anthropic()

message = client.messages.create(
    model="claude-haiku-5-5",
    max_tokens=1024,
    output_config={"effort": "low"},
    messages=[{"role": "user", "content": "Summarize this customer feedback in 2 sentences: [feedback text]"}],
)
print(next(block.text for block in message.content if block.type == "text"))
```

This is a Messages API call to Claude Haiku 5.5 running at `low` effort.